**A setup token issued for a different MCP tunnel**

Even a correct tunnel ID fails in setup when the setup token belongs to some other MCP tunnel, and the remedy in Claude Enterprise is to rerun setup with a new token. Before concluding that, check your ID against the tunnel's page and fix it if the two disagree. Other 404 wording leads to different checks: confirm that your images passed release verification and that a forward proxy, if present, lets `anthropic-beta` through. The ID and token cases both appear as a 404 with `Tunnel not found`.